**Q: I'm sketching out a Zoom meeting bot for Windows. Does one controller handle everything, or do I end up juggling several?**

Expect several. The Windows Meeting SDK architecture guide in the partner-built Zoom plugin, part of Anthropic's knowledge-work-plugins repository on GitHub, says real bots typically use multiple controllers. A controller is the object that exposes one meeting feature. The guide's example function `SetupAdvancedBot()` combines five of them, for audio, video, chat, participants and recording, and obtains each from `meetingService`, the `IMeetingService` object:

```cpp
IMeetingAudioController* audioCtrl = meetingService->GetMeetingAudioController();
IMeetingVideoController* videoCtrl = meetingService->GetMeetingVideoController();
IMeetingChatController* chatCtrl = meetingService->GetMeetingChatController();
IMeetingParticipantsController* participantsCtrl = meetingService->GetMeetingParticipantsController();
IMeetingRecordingController* recordingCtrl = meetingService->GetMeetingRecordingController();
```

In that function the bot mutes itself, keeps video off, posts a chat message, tracks participants and starts raw recording if it is allowed.